**Voyage AI embeddings and similarity measures**

Voyage AI embeddings are the vectors that the Claude Cookbook's Retrieval Augmented Generation guide (published July 2, 2024) uses in its basic RAG system with an in-memory vector database. A reference answer in the guide's evaluation set states that these vectors are normalized to length 1. Because of that normalization, the similarity between two Voyage embeddings can be calculated with either dot product or cosine similarity, and the two methods are equivalent.